The phone line that lets employees report wrongdoing is run by Marcus, who works in the ethics office. When the finance team began its yearly internal controls assessment, he wondered whether his work, and the company's program for spotting and preventing fraud, had anything to do with it.

They do, according to the audit-support skill in Anthropic's finance plugin. Among its entity-level controls, meaning broad controls at the organizational level that affect multiple processes, the skill counts a whistleblower or ethics hotline, and also fraud risk assessment and anti-fraud programs. It adds management monitoring of control effectiveness to the same group. Marcus's hotline, the fraud program and management's monitoring can therefore all be listed as entity-level controls in the SOX 404 documentation. The skill does not give audit or legal advice, and qualified financial professionals should review the workpapers.